**Worked example: tracing a March MCP release**

SEP-3398 (accepted 2026-10-14) gives each Model Context Protocol (MCP) specification release an eight-month cycle. This example uses schematic dates for a March 2028 release, which illustrate the cadence and are not deadlines.

Start from a target of 2028-03-28 and count back eight calendar months to 2027-07-28, when the cycle begins. Planning takes the first two months, ending on 2027-09-28. The Core Maintainer review window then runs to 2028-01-13, and stabilization fills the remaining time until publication.

Inside stabilization sits the hard freeze, 1 month before release, which here means late February. From then on, specification changes are restricted to emergencies. On release day, three things are published: the specification, the release notes, and readiness guidance.

Now add the following cycle. Planning for the September 2028 release begins 2 months before the March release, on 2028-01-28 in this schematic. From late January through late March the two cycles overlap, with March stabilizing while September is planned. On 2028-03-28, the March release day, September planning ends and its Core Maintainer review window opens. The pattern repeats from late July through late September, when the September release stabilizes and the next March cycle is in planning.

Counting backward like this produces targets only. Milestones are stated in calendar months before release, half-month intervals included, and the published release calendar is what defines the exact dates and deadlines.